# Code review: a Python script that creates a WIF federation rule

The pull request provisions a Workload Identity Federation (WIF) rule through the Claude Platform Admin API. Such a rule links an issuer (a registered OIDC provider) to a service account (a non-human identity). The goal is for GitHub Actions deploys from the main branch to act as that account.

Submitted version, which has two defects:

```python
rule = client.organization.federation.rules.create(
    name="GHA_Deploy",
    issuer_id="fdis_01ABCDEFabcdef0123456789XY",
    match={
        "subject_prefix": "repo:my-org/my-repo:ref:refs/heads/main",
        "claims": {"repository_owner": "my-org"},
    },
    target={
        "type": "service_account",
        "service_account_id": "svac_01ABCDEFabcdef0123456789XY",
    },
    oauth_scope="workspace:developer",
    token_lifetime_seconds=600,
)
```

**Comment 1: the name is invalid.** Names of service accounts, issuers and rules must match `^[a-z0-9-]+$`, which excludes capital letters and underscores. Length is limited to 1 to 255 characters. Uniqueness is required within the organization for each resource type, so confirm that no other rule uses the new name.

**Comment 2: no workspace is given.** Every create request needs either `workspace_id` or `applies_to_all_workspaces: true`. This job deploys to one workspace, so `workspace_id` fits, and the rule is enabled there as soon as it is created.

**No change needed.** The `match`, `target` and `token_lifetime_seconds` arguments are well formed, and `workspace:developer` is a scope that OAuth callers are allowed to assign.

Approved version:

```python
client = anthropic.Anthropic()

rule = client.organization.federation.rules.create(
    name="gha-deploy",
    issuer_id="fdis_01ABCDEFabcdef0123456789XY",
    match={
        "subject_prefix": "repo:my-org/my-repo:ref:refs/heads/main",
        "claims": {"repository_owner": "my-org"},
    },
    target={
        "type": "service_account",
        "service_account_id": "svac_01ABCDEFabcdef0123456789XY",
    },
    workspace_id="wrkspc_01JwQvzr7rXLA5AGx3HKfFUJ",
    oauth_scope="workspace:developer",
    token_lifetime_seconds=600,
)
```